`resolved_by` on a spend limit increase request in the Claude Enterprise Admin API records who approved or denied it. The value is a `user_actor` when an admin acted in claude.ai. That includes auto-resolution through raising a seat-tier limit, enabling usage credit billing for the organization, or raising the member's limit. It is a `scoped_api_key_actor` when the request was resolved via the API. Three cases give `null`: the request is still pending, the resolving admin's account has since been deleted, or Anthropic support resolved it. The API is a public beta for Enterprise plans with usage credits enabled.